**Q: Two wishes for our Claude connector: skip the consent screen for an organization's users, and let newcomers create an account during connection. Does Claude have anything for these?**

A: Each wish maps to a separate option. Enterprise Managed Auth connects an organization's users to your remote MCP server without a consent screen, which is also called auto-connect. For newcomers, add Claude as a sign-in option, which lets people sign up using their Claude account while they connect. Neither is the same as lazy authentication, a third option that leaves some tools open so people can use them immediately and sign in only when Claude reaches a tool needing their account.